On the Claude API, `anthropic_external_key` gets an apply of its own. When the Anthropic Terraform provider's provider block uses that platform, and Anthropic has been granted access to the encryption key, work in this order:

1. Apply the `anthropic_external_key` resource by itself.
2. Validate the key.
3. Set `external_key_id` on the `anthropic_workspace`.

The third step attaches the key, and it can't be undone: the workspace can't have that key detached or replaced afterward.